**Gaps in Claude's visible text with async tools (Messages API)**

Async tools let Claude keep working while a slow call runs, and its words can fail to reach the application in two situations. Text written before a `wait` call doesn't always arrive as a `text` block. Separately, when a user message arrives while Claude is calling other tools, the reply often doesn't arrive, because there is no wait answer to carry Anthropic's recommended reply text. A message that isn't urgent is best kept until Claude calls only `wait` or ends its turn.